**Briefing for administrators: Claude Code 2.1.224 and 2.1.225**

Four changes in these two Claude Code releases concern people who run the tool for an organization.

**Where sessions run.** Version 2.1.224 added self-hosted environments for Team and Enterprise plans. The command below turns your own machines or containers into a place where Claude Code web, mobile and desktop sessions can run:

```bash
claude self-hosted-runner
```

**Fewer repeated approvals.** Managed settings come with an approval prompt. Since 2.1.224, that prompt stays away after a re-login or a switch of organization, provided the organization's settings have not changed.

**Masking credentials in the sandbox.** Also in 2.1.224, the sandbox received three groups of credential-masking options. Structured environment values are handled by `extract` and `onExtractNoMatch`. JWT-aware masking uses `decode: "jwt"` together with `maskClaims`. AWS SigV4 re-signing uses `awsPairs` and `sigv4`. Two conditions apply to all of them: they need `network.tlsTerminate`, and Claude Code honors them only when they come from user settings, managed settings or settings passed with `--settings`.

**Spend limits that explain themselves.** With 2.1.225, the usage warning in Claude Code supports gateway spend limits. A user who reaches the limit sees a message naming the cap, the time at which it resets and the operator's own message. The gateway must itself be on 2.1.225 for this to work, so updating only the users' copies of Claude Code is not sufficient.